**How to verify time alignment with the `root-cause-capa` skill**

This procedure comes from the `root-cause-capa` skill in Claude for Manufacturing, a plugin in Anthropic's claude-plugins-official repository. The skill tells Claude to verify that timestamps from different plant systems line up before it runs any pattern check, and to put the result in the evidence appendix instead of treating alignment as an assumption.

**Gather what is already known.** The plugin's `onboarding` skill has already established the plant's timing facts, and Claude is told to read them from the `## Plant context` block rather than ask the user again. There are three items:

- each system's timezone, and whether its timestamps are zone-aware or naive (carrying no zone);
- the production-day boundary and the cross-midnight attribution rule;
- the observed clock skew from the offset self-check.

**Run the four steps.**

1. Convert every data source onto one zone-aware timeline, and name the zone in the output.
2. Apply the known per-source offset from the self-check.
3. Find at least one event visible in two sources and confirm that they now agree. The usual anchor is a production stop appearing in both the MES (manufacturing execution system) export and the historian, the system that samples at high frequency.
4. State the residual uncertainty.

**Give the uncertainty a size.** The fourth step asks for a quantity. The skill's time-alignment reference calls "Aligned to within about two minutes" a useful statement and says that "Aligned" on its own is not. The verification result, including that figure, belongs in the evidence appendix.